To follow the Docker Compose quickstart for self-hosted Claude Managed Agents, you need the current release, since earlier releases don't fit its commands. Getting the current one means asking your Anthropic account team, and bringing a running deployment up to it means working through the self-hosted upgrade guide. You can tell that an archive is outdated by looking inside it: an earlier release has no `compose` directory.